**MCP auth tokens versus REST API tokens**

MCP auth tokens and REST API tokens come from different auth systems, even when one company issues both. An MCP auth token logs in to a Model Context Protocol server, while a REST API token is the service's native API key. For a Claude Managed Agents vault credential aimed at a hosted MCP server, the native key is typically the wrong choice. Hosted servers such as `mcp.linear.app` and `mcp.notion.com` typically require OAuth bearer tokens.